Working from your own machine, you may need both to onboard a customer to Enterprise Frontier Safeguards (EFS) and to send Messages API requests through one specific Claude Platform workspace. For the requests, sign in under a CLI profile for the target workspace, activate that profile with `ant profile activate <profile>`, and run `ant auth status` to check the outcome, since misrouted requests can succeed without EFS. For the onboarding work, which consists of the user profile and eligibility list calls, the credential is CLI sign-in.